Tomasz runs a finance dashboard with an embedded agent. When an analyst clicks "Enable reports", he wants to attach a plugin folder to the live conversation and show a green tick only if it really loaded.

With the TypeScript Agent SDK, the value returned by `reloadPlugins()` gives him that proof. On the running query `q`, he passes the folder in `addPlugins` and prints the install path of every loaded plugin:

```typescript
const result = await q.reloadPlugins({
  addPlugins: [{ type: "local", path: "/opt/my-app/plugins/reports" }]
});

console.log(result.plugins.map((plugin) => plugin.path));
```

A successful load puts `/opt/my-app/plugins/reports` in the printed list. The plugin's commands then appear in `result.commands` and its subagents in `result.agents`, which Tomasz can use to refresh his menus. He needs Agent SDK v0.3.301 or later and Claude Code v2.1.301 or later for `addPlugins` to work.